A sailing app shows animated weather radar loops and asks Claude which way the rain is moving. The answers describe a single still picture and say nothing about motion.

Claude does not support animation. When it receives an animated image, it uses the first frame only, so the rest of the loop never reaches the model. The accepted image formats are JPEG, PNG, GIF and WebP, with the media types `image/jpeg`, `image/png`, `image/gif` and `image/webp`. GIF appearing on that list means the file is accepted, not that it is played.

To give Claude the movement, the developer can export several frames as stills and send them as separate `image` blocks in one Claude API request, each introduced by a text label such as `Image 1:`, since Claude analyzes multiple images jointly. Radar images stored in any other format need converting to one of the four first.